**Renaming a service account that a federation rule points at**

*Isn't a service account's name just an in-place edit in the Anthropic Terraform provider? Mine is the target of a federation rule and I want to rename it.*

No, a rename replaces the service account. Because a federation rule targets yours, the order of operations matters:

1. Add `lifecycle { create_before_destroy = true }` to the service account.
2. Set `deletion_protection = false` on it, and apply that change alone.
3. Edit the name and apply.
4. Restore `deletion_protection = true` and apply once more.

The `create_before_destroy` setting controls the sequence in step 3. Terraform first creates the new service account and updates the federation rule, and only afterward archives the old account.